An engineering manager at a car-sharing company is writing a checklist for four teams. Pricing explanations are in Python, the chat widget is in TypeScript, the fleet back office is in C#, and the damage-report intake is in Go. Every team calls Claude, and all of them should report those calls to one monitoring system.

The Anthropic SDK's OpenTelemetry tracing serves all four, emitting a span for each request the SDK sends. The first checklist item is to install or upgrade to the latest Anthropic SDK:

```bash
# Python
pip install --upgrade anthropic

# TypeScript
npm install @anthropic-ai/sdk@latest

# C#
dotnet add package Anthropic

# Go
go get github.com/anthropics/anthropic-sdk-go/v2@latest
```

The Go module path contains `/v2`. Any team whose service doesn't use the OpenTelemetry SDK yet also installs it, and each application's exporter sends its spans to the observability platform.